Project tags have no retroactive effect in Usage and Cost Analytics API reports (beta grouping, Claude Enterprise only). A tag is a key and value on a claude.ai project, for example `cost_code` and `CC-4410`. Usage counts toward whatever value the project had when the usage occurred, so setting, changing or removing the tag leaves earlier usage where it was. The practical rule is to tag a project before work starts in it.